**Troubleshooting: unexpected results from List Invites**

These entries cover `GET /v1/organizations/invites`, the endpoint in the Claude API's beta organization API that lists an organization's invites.

**The list includes accepted and expired invites, but I wanted only pending ones.**
Without a `statuses[]` parameter, the endpoint returns `pending`, `accepted` and `expired` invites alike. Add `statuses[]=pending`. To include a second state, repeat the parameter; the values are OR'ed together.

```bash
curl -G https://api.anthropic.com/v1/organizations/invites \
    -d 'statuses[]=pending' \
    -d 'statuses[]=expired' \
    -H 'anthropic-version: 2026-10-21' \
    -H "Authorization: Bearer $ANTHROPIC_API_KEY"
```

**An `email` lookup finds nothing, and I suspect capitalization.**
Letter case is not the cause. The `email` filter is normalized and case-insensitive, matching the same way as the Users list's `email` filter. It compares against the address the invite was sent to, so confirm that address, and check whether another filter in the request excludes the invite.

**I want to filter by date or by who created the invite.**
The six optional query parameters are `after_id`, `before_id`, `email`, `limit`, `roles[]` and `statuses[]`, and none of them is a date or creator filter. Despite their names, `after_id` and `before_id` take object IDs for pagination. Fetch the invites and filter in your own code. The example invite object carries `invited_at`, `expires_at` and `accepted_at`, plus `created_by`, an object with `type: "user_actor"` and a `user_id`. It also shows `type: "invite"`, an `id` beginning with `invite_`, `email`, `role`, `status` and `rbac_group_ids`, which is an array of strings.